Jonas runs an incident-archiving service that should receive events for as long as the company exists. His workaround was to request an absurdly large number of milliseconds.

The MCP Events Extension (SEP-3415, 2026-10-05) has an explicit option for webhook subscriptions. Jonas sends `ttlMs: null` on `events/subscribe`, and a willing server answers with no expiry:

```jsonc
// in the request params
"ttlMs": null

// in the response
"refreshBefore": null
```

With `refreshBefore: null`, the subscription persists until the client calls `events/unsubscribe` or the server terminates it. A server MUST NOT return `null` unless the client suggested `ttlMs: null`, because no expiry exceeds every finite suggestion. Asking does not guarantee it: a server unwilling to grant no expiry returns a finite `refreshBefore` timestamp. Jonas's client must handle that like any other grant and call `events/subscribe` again before it passes.